**Q: My single Claude agent is juggling too much in one context. Can Claude Managed Agents split a job across several agents without me running separate sessions?**

Yes. Multiagent orchestration, part of Claude Managed Agents (beta, header `managed-agents-2026-04-01`), lets one agent coordinate with other agents to finish complex work, and all of it happens inside a single session.

Two properties matter for your case. The agents can work in parallel, and each one has its own isolated context rather than sharing one with the others. That setup helps improve the quality of the output. It can also shorten the time to completion, though a faster finish is a possibility rather than a guarantee.